Whether a person requests the morning report, an operating-system scheduler launches it, or Claude Code's own scheduling starts it, the output should be identical. A run that never blocks on a question, and that rewrites a day's report instead of duplicating it (idempotence), is what makes this possible. Delivering that sameness across triggers is how the scheduling document of Anthropic's Claude for Manufacturing plugin defines the plugin's job.